`org_user_invite_accepted` is a Claude Compliance API activity type that records that an organization user invite was accepted. The endpoint `GET /v1/compliance/activities`, which lists compliance activities for the authenticated tenant, returns it as an `OrgUserInviteAccepted` object. Like the other activities in that feed, it has an `actor` field along with optional `id` and `created_at` fields.